Identifying a problem and talking it through, as opposed to building the solution, is the purpose of one of the two kinds of group in the Model Context Protocol (MCP) project. Such a group writes problem statements, use cases and recommendations, and gives input to working groups and Specification Enhancement Proposals (SEPs). It continues while the topic stays relevant and is led by Facilitators. MCP calls this an interest group, with Security as an example.